**AgentCore Runtime containers and long approval waits**

Amazon Bedrock AgentCore Runtime gives each Claude Managed Agents session (beta on Bedrock) its own container, and a long wait for approval can outlast that container along with the files inside it. Such waits have no time limit. Once a tool call is waiting, the session stays paused until your client either responds to the confirmation request or interrupts the session. Each confirmation must travel in its own request.